Guests at a hotel chain chat with a concierge agent on their phones, and the connection often breaks in elevators. The developer wants the typing effect to resume at the exact word where it stopped, so she is searching for a way to fetch the fragments that were lost.

Claude Managed Agents (beta) has no such request. The fragments are event deltas, the `event_delta` events that preview a reply during generation. They go only to the connection that opted in with the `event_deltas[]` query parameter, and only while that connection stays open. A reconnect replays nothing, and missed deltas cannot be re-requested. The rule is the same for the session-level stream and for every session thread stream.

Her app should drop the idea of resuming. It can reopen the stream, list the event history, and display the buffered `agent.message`, which holds the full reply.